A support manager looks after a Slack channel where her team works with Claude. She is tired of updating the channel's model after each release, and a new hire says that Claude keeps privately telling him to sign in.

Both points relate to Claude Tag changes listed in the Claude Code 2.1.284 changelog. Claude Tag gained model family choices such as "Opus (latest)", available for a thread, a channel default or a DM. The choice follows the newest model in that family, so she sets the channel default to "Opus (latest)".

The repeated message is also deliberate. Claude Tag was changed so that Claude posts its private sign-in notice at every @mention from someone who hasn't connected their Claude account, instead of going quiet after the first. The new hire needs to connect his account.